Ines wants a nightly job to get a one-off answer from her coding assistant and save it to a file. Her first draft of the script stopped at once with this error:

```
Input must be provided either through stdin or as a prompt argument when using --print
```

She had called Claude Code with the `--print` flag and given it nothing to work on. That mode needs input from one of two places. The first is a prompt argument on the command line:

```
claude --print "Summarize yesterday's commits"
```

The second is stdin, the standard input stream, which a pipe fills:

```
cat prompt.txt | claude --print
```

Either form meets the requirement, and the error appears when both are missing. Ines keeps her instructions in a text file that teammates edit, so she picks the piped version for the job.